**"Results are older than the policy allows"**

When the **Claude Approvals** check on a pull request fails with the title **Results are older than the policy allows**, the evaluation's results have outlived the time limit in the policy. That limit comes from `max_age`, written inside a rule's `verdict` in `.claude/approvals.yml`. Claude Approvals accepts durations as short as `1m` and as long as `83d`. Each duration is a whole number plus one of the unit letters `s`, `m`, `h`, or `d`, as in this verdict:

```yaml
verdict: { claude: approves, seats: 1, max_age: 12h }
```